Moving traffic off EFS is one of the actions that a platform can take to end Enterprise Frontier Safeguards (EFS) for a customer it serves. It is also the prescribed response when the customer's user profile shows `programs.efs.status` (`Programs.Efs.Status` in C# and Go) as `rejected`. Timing matters here, since Anthropic can withdraw a customer's approval and then refuse that customer's requests in a workspace with EFS on. One exception applies: for a customer who gets zero data retention (ZDR) instead of EFS, the platform follows the rules for stopping ZDR rather than the usual `rejected` response.